# The layers of a protected MCP endpoint in the TypeScript SDK

In Model Context Protocol (MCP) authorization, the MCP server is an OAuth resource server: it validates access tokens and leaves issuing them to an authorization server. The MCP TypeScript SDK divides the server's work among four pieces.

The outermost piece is the Express app. `createMcpExpressApp` from `@modelcontextprotocol/express` creates it and, for a server bound to localhost, validates the `Host` and `Origin` headers. The authorization example listens on port 3000 at `127.0.0.1`.

Discovery comes next. `mcpAuthMetadataRouter`, from the same package, serves the Protected Resource Metadata (PRM) document at `/.well-known/oauth-protected-resource/mcp`. Some older clients search the MCP server itself for the authorization server's metadata, so the router mirrors that document too.

The third piece is `requireBearerAuth`, also from `@modelcontextprotocol/express`. It runs a token verifier that you write on every request. A request with no token or an invalid one receives a `401` challenge, and a token that lacks a required scope receives a `403` challenge.

The protocol handler is last. `createMcpHandler` from `@modelcontextprotocol/server` takes `createServer`, a function returning a new `McpServer` whose tools were added with `registerTool`. `toNodeHandler` from `@modelcontextprotocol/node` wraps the result.

```typescript
const app = createMcpExpressApp();

app.use(
  mcpAuthMetadataRouter({
    oauthMetadata,
    resourceServerUrl: MCP_SERVER_URL,
    scopesSupported: ["mcp:tools"],
  }),
);

const requireAuth = requireBearerAuth({
  verifier: { verifyAccessToken },
  requiredScopes: ["mcp:tools"],
  expectedResource: MCP_SERVER_URL,
  resourceMetadataUrl: getOAuthProtectedResourceMetadataUrl(MCP_SERVER_URL),
});

const handler = toNodeHandler(createMcpHandler(createServer));
app.all("/mcp", requireAuth, (req, res) => void handler(req, res, req.body));

app.listen(3000, "127.0.0.1", (error) => {
  if (error) throw error;
});
```

In this listing, `MCP_SERVER_URL` is `new URL("http://localhost:3000/mcp")`, `oauthMetadata` is the fetched authorization server metadata, and `verifyAccessToken` is your verifier.